Each sandbox pod started by the `cma-sandboxes` Helm chart, Anthropic's Kubernetes setup for one Claude Managed Agents (beta) sandbox per session, runs the `ant` CLI worker. Two limits on features apply to these pods. Memory stores are supported, with the default sync settings. Custom tools are not supported at all, so an agent that relies on them isn't served by this chart's pods.